Full system access is what a command receives when it runs with `dangerouslyDisableSandbox: True` in its tool input under the Python Agent SDK. The model sets that flag to request execution outside the sandbox, and the request goes through Claude Code's permission evaluation. Because of the access involved, check these calls with care in the `can_use_tool` permission callback. The sandbox setting that makes the request available to the model is `allowUnsandboxedCommands`.

```python
if tool == "Bash" and input.get("dangerouslyDisableSandbox"):
    print(f"Unsandboxed command requested: {input.get('command')}")
```